**Q: My `.claude/settings.json` is git-ignored. If I start Claude Code with `--worktree`, or resume an old session, do my permission rules survive?**

Claude Code 2.1.361 (January 6, 2027) made a change for each case.

For `--worktree` sessions, the release kept the `permissions.deny` rules and most `permissions.ask` rules of a git-ignored or untracked `.claude/settings.json`. The word "most" matters here: the deny rules are kept, but not every ask rule is guaranteed to carry over.

For resumed sessions, the release kept the deny and ask permission rules that were set for that session alone. A restriction that you added for one session only is therefore still in place when you resume that session.